A developer at an invoicing startup sends scanned bills to Claude and draws boxes around the totals it finds. The boxes keep landing a little above and to the left of the real numbers, and she has started multiplying them by a guessed correction factor.

The offset appears because Claude reports pixel positions in the picture it actually processes, which is the upload after it has been shrunk to fit the model's native resolution. On the Claude API, the most dependable fix is to do that shrinking herself before the upload. She computes the size Claude would resize the scan to, scales the file to those dimensions, and sends that version. Her copy is then identical to what Claude works on, so every returned box can be drawn straight onto it with no conversion step and no guessed factor.